Client-side fallback is the pattern to use for fallback behavior with Claude in Amazon Bedrock on the `bedrock-mantle` endpoint. It takes the place of server-side fallback, which is controlled by the `fallbacks` parameter and is not supported on that endpoint. Messages API requests sent to `/anthropic/v1/messages` on `bedrock-mantle` therefore cannot depend on `fallbacks`.